**Q: My team does all our Claude work through Amazon Bedrock. Is there a way to build autonomous agents there without running the agent infrastructure ourselves?**

A: Yes. Anthropic announced that Claude Managed Agents for Amazon Bedrock is available in public preview. With it, Bedrock customers can build autonomous agents while AWS manages the infrastructure and the data processing. Claude Managed Agents is Anthropic's suite of composable APIs for building and deploying agents at scale. The Bedrock release is not the only route for AWS customers: it gives them another way to build with Claude Managed Agents, alongside Claude Platform on AWS. At the time of the announcement, the Bedrock offering was in public preview.